Every night, a product-catalog service submits thousands of description-writing requests to the Claude API as one batch. After the team enables Enterprise Frontier Safeguards (EFS) on the workspace that carries its retailers' traffic, the nightly submission is rejected.

The cause is the organization's data arrangement. On Claude Platform, a workspace with EFS on turns away new batches when the organization has Legacy Zero Data Retention (ZDR). An organization without Legacy ZDR doesn't hit that refusal, but a different consequence applies: Anthropic keeps the prompts and responses of those batches somewhere other than the bucket that the organization connected as customer-owned storage.

Before moving batch jobs into an EFS workspace, the team should therefore check one thing. With Legacy ZDR, new batches won't be accepted there. Without it, batch content is stored outside the team's bucket.